**`agent.custom_tool_use` after you allow it**

`agent.custom_tool_use` reports a call to a custom tool, meaning a tool that your own application runs, in Claude Managed Agents (beta). When its `evaluated_permission` is `"ask"`, sending `user.tool_confirmation` with `"result": "allow"` grants permission but executes nothing. Two jobs remain for your application: run the allowed custom tool, then send its result to the session. Run the tool only if you approved the call.